`developer` is the role value to supply when the Claude Admin API is used to create the identity behind a federated token, and it goes in the `organization_role` field. In Workload Identity Federation (WIF), a federated token does not act as a person. It acts as a non-human identity, which a federation rule names as its target. That identity is called a service account, and its ID begins with `svac_`.